Replicant MCP, an Android MCP server available as a plugin in the Claude marketplace, has three UI tools, each named with the `ui-` prefix. It also includes two tools outside that group, called `cache` and `rtfm`. Written exactly, the five names are:

```
ui-query
ui-action
ui-capture
cache
rtfm
```